**Claude legal plugins: open source?**

Yes. Anthropic publishes the legal plugins covered in its guide "Claude for the legal industry" in an open-source GitHub repository, which the guide lists under its resources as the "Open-source legal plugins repository." Plugins are one part of the Claude ecosystem for legal, alongside connectors, partner MCP apps, and pre-built agent roles. The guide's open-source description attaches to the plugins it covers. For help getting them running, the legal tutorials on Claude.com include step-by-step guidance on installing the legal plugins.